An employee signed in to their Enterprise Claude account can link a personal Gmail account even when the organization has its connector domain restriction turned on. Personal services coming into the Enterprise account are outside what the restriction covers, since it targets only verified-domain work identities being connected from Claude accounts outside the organization. This one-way design describes the Claude Enterprise setting "Restrict verified-domain connectors to your enterprise."